**The `bedrock-runtime` client in PHP**

The `bedrock-runtime` client of the Anthropic PHP SDK is the class `Anthropic\Bedrock\Client`. Its job is to call Claude through the `InvokeModel` API of Amazon Bedrock. An instance comes from one of two static constructors, meaning methods that are called on the class itself:

- `Anthropic\Bedrock\Client::fromEnvironment()`
- `Anthropic\Bedrock\Client::withCredentials()`

The class is distinct from `Anthropic\Bedrock\MantleClient`, which sits in the same namespace and serves `bedrock-mantle`.